**What should the file-type allowlist on my upload form contain if the pictures go on to Claude?** *It's a plant-identification hobby site, and I'd like to reject unusable files up front.*

Allow four media types: `image/jpeg`, `image/png`, `image/gif` and `image/webp`. Those are the supported image types in the Claude Messages API, so JPEG, PNG, GIF and WebP files can pass your check. The capability you're using is called vision, which means one request can hold images along with text. A plant photo and the question "What species is this?" can travel together in the same user message.

```python
ALLOWED_TYPES = {"image/jpeg", "image/png", "image/gif", "image/webp"}
```

A file in any other format falls outside the supported list, so reject it or convert it to one of these four before sending.